`items.model` is the model identifier and configuration of each agent returned by the `anthropic_beta_agents` data source in the Anthropic Terraform provider (public beta). It has four read-only attributes. `id` names the model that powers the agent, `effort` says how hard Claude works on each inference call, `inference_geo` is the geographic region for inference, and `speed` is the inference speed mode.

```hcl
data "anthropic_beta_agents" "all" {}

output "first_model_id" {
  value = data.anthropic_beta_agents.all.items[0].model.id
}
```